Amazon Bedrock offers two APIs that can carry model calls from a self-hosted Claude Managed Agents server, and each goes with different permissions on the server's AWS role. The default, `invoke_model`, goes with `bedrock:InvokeModel` and `bedrock:InvokeModelWithResponseStream`. The alternative, `messages`, is the `bedrock-mantle` endpoint of Claude in Amazon Bedrock, and it needs `bedrock-mantle:CreateInference` in their place. Choose between them with `inference.api` (`CMA_INFERENCE__API`), which has meaning only under the `bedrock` provider.